Text that follows the closing `</code>` tag disappears when a Claude reply's prose is sliced only up to the opening `<code>` tag. In the Python below, `response` is the reply string, and the slice ends at `start_index`:

```python
start_tag = "<code>"
start_index = response.find(start_tag)
non_code_response = response[:start_index].strip()
```

Remarks placed before the code survive, while remarks placed after it do not. These lines belong to `extract_code_and_response`, the helper in the Claude Cookbook's March 13, 2024 recipe "Using Haiku as a sub-agent", which takes that slice whenever both tags are present.